The marker `[agent token removed]` appears when an MCP server simply echoes an agent's identity token, for example in a tool's error message, and the self-hosted Claude Managed Agents server replaces it. With either `auth` or `agent_token_header` on the MCP entry, the server also doesn't give that signed JWT to the model or to the worker running shell and file tools. The marker has a limit: an MCP server can write the token into a tool result in pieces or in another encoding. The model reads that result, as can anyone able to read the session's events, including the worker.